Posts with hundreds of thousands of impressions, invitations to speak and new business are what users of one thought leadership platform said their published perspectives brought them. Alongside those user reports, Anthropic's case study lists an internal result: Claude Code was producing a growing share of the company's own codebase. Both findings concern Pressmaster, a startup on the Claude Platform.